Secret AWS values are never passed to a session as environment variables when Claude Desktop on 3P with Amazon Bedrock is set up for in-app AWS sign-in. They go into the session's AWS credentials files instead. The app obtains them at the start of every task or Code session by exchanging the stored token with IAM Identity Center, and the short-lived credentials it receives are scoped to the account and permission set that the administrator configured. To read them, the session uses `AWS_SHARED_CREDENTIALS_FILE` and `AWS_PROFILE`.